**Writing a keyboard shortcut for the computer toolset**

Keyboard shortcuts in the Claude beta Messages API's computer toolset join their parts with a plus sign: "alt+Tab" and "ctrl+s" have one modifier, while "ctrl+shift+Escape" has two.

```json
{"text": "alt+Tab"}
```

Letter case in a key name makes no difference. Familiar names work for the arrows ("Up", "Down", "Left", "Right"), for navigation ("Home", "End", "Page_Up", "Page_Down") and for "Return", "Tab", "Escape", "Delete" and "BackSpace". These conventions apply to the `text` input of the action named `key`.